To check a pull request for vulnerabilities from the command line, send its diff to Claude Code in non-interactive mode and ask for JSON output:

```bash
gh pr diff "$1" | claude -p \
  --append-system-prompt "You are a security engineer. Review for vulnerabilities." \
  --output-format json
```

The review text lands in the JSON's `result` field. Save these lines as a shell script, for example `review.sh`, and pass the PR number as its first argument. With `bash review.sh 123`, the shell substitutes `123` for `"$1"` and the script retrieves PR 123's diff.